# How to turn on SCIM directory sync in Claude or Claude Console

SCIM directory sync adds and removes members as an Identity Provider (IdP) directory changes. These steps apply to Enterprise plans and to Console organizations that have their own parent organization or belong to an Enterprise parent organization. Team plans, and Console organizations joined to a Team plan's parent, can use Just-in-time (JIT) provisioning but not SCIM.

**Before starting,** finish single sign-on (SSO) setup, which includes verifying the domain and configuring SSO with the IdP. You also need the Owner role in Claude or the Admin role in Console.

1. Open the right settings page. In Claude it is Organization settings > Organization and access, at claude.ai/admin-settings/organization. In Console it is Identity and access, at platform.claude.com/settings/identity.
2. Find User provisioning, which offers three modes: Invite only, Just-in-time (JIT) and SCIM directory sync.
3. Next to SCIM directory sync, click "Setup SCIM" (the label may read "Manage SCIM").
4. Work through the WorkOS setup guide, copying the values WorkOS provides into the Anthropic application in your IdP. The connection has to exist before SCIM is enabled. Invite only and JIT skip steps 3 and 4.
5. Select SCIM directory sync, but do not click "Save changes" yet.
6. Confirm in the IdP that every user is assigned to the Anthropic application.
7. Either click "Save changes", which triggers the initial provisioning, or toggle on Enable group mappings and configure groups first.

**Warning:** users who are not properly assigned at the moment of saving are deprovisioned from the organization, and the same risk applies when switching to JIT. Where it is available, the admin console shows a preview of the sync's changes, including the number of members to be removed. Read it before confirming, and cancel if that number is larger than you expected.